The FullEnrich plugin for Claude requires a FullEnrich account and charges for some actions in credits. Search previews are free. Three kinds of action consume credits: enrichment, which adds work emails and phone numbers to selected contacts; reverse email lookup; and search exports. A user can therefore preview a search for B2B contacts or companies at no cost, but exporting that search uses credits.